**Message threads (beta): a latency feature**

Message threads, in beta, end the resending of a conversation for as long as the thread lasts. The benefit is a lower time to first token. Cost does not drop, because the model still reads the whole conversation, so keep `cache_control` on every request for prompt caching. Threads support neither compaction on demand nor most context editing. On the Claude API, Claude Platform on AWS and Claude in Microsoft Foundry, they accept one form of threshold compaction.